Kwame set his pipeline to block a merge whenever the review step returns nonzero. A change with real bugs went through with a green check.

The exit code of `claude ultrareview`, Claude Code's subcommand for the research-preview ultrareview, reports whether the review ran, not whether it found anything:

- **0**: the review completed, with or without findings.
- **1**: it failed to launch, was stopped, hit a cloud session error, or timed out. An untrusted folder also gives 1, including answering `n`, pressing Enter, or pressing Ctrl-C at the trust question.
- **130**: Ctrl-C was pressed while launching the review, waiting for findings, or sending the `--post` comment.

To gate on bugs, Kwame has to inspect the findings on stdout, for example the raw `bugs.json` payload:

```bash
claude ultrareview 1234 --json
```